Forty accountants are joining on Monday, some on Macs with Google Chrome and some on Windows PCs with Microsoft Edge. Omar, the desktop technician, has to get them all ready for Claude to work in their browsers alongside Claude Desktop on third-party (3P).

They need Claude in Chrome, Anthropic's browser extension, and there are two ways to get it onto a machine. Users can install it themselves from the Chrome Web Store, in Google Chrome or Microsoft Edge on macOS or Windows. Alternatively, an admin can deploy the extension to them with Chrome's management policies.

After installation, each accountant signs in to the extension with the work account used in Claude Desktop. On 3P, this works only for organizations managed from the Enterprise Admin Console, with **Enable for your team** turned on.